Project managers in Daniel's professional development course say that a four-item checklist does not resemble their work with AI. They make big-picture decisions, and inside those they make many smaller moment-to-moment ones. Daniel wants a way of teaching that shows both layers.

Claude Academy's course on teaching AI Fluency offers the two-loops approach, also called loop-based. It teaches the AI Fluency Framework as nested strategic and tactical processes. Like the non-linear approach, which moves flexibly between competencies, it benefits more experienced students because it reflects real-world complexity. Daniel's managers already work with AI, so the approach fits them, whereas beginners do best with the sequential linear approach. After Lesson 1 introduces the approach, the next lesson explores the Delegation-Diligence loop, a framework for responsible design and decision-making in AI collaboration.